**For Claude Platform on AWS in PHP, I figured `anthropic-ai/sdk` would be the only Composer dependency. True?**

There is a second one. The PHP install for Claude Platform on AWS, the Anthropic-operated route to Claude through AWS infrastructure, also includes `aws/aws-sdk-php`:

```bash
composer require anthropic-ai/sdk aws/aws-sdk-php
```

The client class is `Anthropic\Aws\Client`. Pass the region and the Claude workspace ID as the named arguments `awsRegion` and `workspaceId`, or leave them out and supply them through the environment:

```php
$client = new Anthropic\Aws\Client(awsRegion: '...', workspaceId: '...');

// or, with both environment variables set:
$client = new Anthropic\Aws\Client();
```

The no-argument form relies on `AWS_REGION` and `ANTHROPIC_AWS_WORKSPACE_ID`. Both values are required one way or the other, because there is no default fallback for either.